**List Slack Channels is not a directory of Slack**

List Slack Channels and List Slack Workspaces, two requests in the beta Claude Tag API for Claude Enterprise organizations, return only what is set up in Claude Tag. Set up means that Claude Tag holds a settings record for the channel or workspace. A channel without such a record is absent from the results even though it exists in Slack. These lists therefore can't enumerate all of a workspace's channels, and the full list is held by Slack.